A startup's prototype prints Claude's reply piece by piece in the server console, yet visitors to the website still wait for the whole answer. The engineer preparing the launch needs to carry those pieces the rest of the way to the browser. Her server already uses response streaming with Claude on Vertex AI, receiving text in chunks as it is generated. In production applications, the server typically forwards these chunks immediately to the client application through WebSockets or Server-Sent Events, so users see responses appear in real time, while the complete conversation history is maintained on the server. With the Python SDK, she sends each chunk onward inside the loop over `stream.text_stream` in a `client.messages.stream` block. After the loop, still inside the block, `stream.get_final_message()` gives her the assembled message to add to that history.